**Can a tool call pause under the `auto` permission policy?**

Yes. In Claude Managed Agents, `always_ask` is not the only permission policy that hands a decision to the client: under `auto`, a call for which no determination was reached is paused too. An agent created with `{"permission_policy": {"type": "auto"}}` therefore still needs a client that can approve or deny. In either case the pause is visible on the stream, where the `agent.tool_use` or `agent.mcp_tool_use` event has `evaluated_permission` set to `"ask"`.

```python
paused = event.type in ("agent.tool_use", "agent.mcp_tool_use") and event.evaluated_permission == "ask"
```